Finding `aiplatform.googleapis.com` or another Agent Platform host in your Claude request URLs means you are not on the Anthropic managed service. The same is true if the Python SDK client in your code is `AnthropicVertex`, or if your Claude models come from the Model Garden page of the Google Cloud console. All three signs identify Google managed, the Google Cloud service where Google operates the Claude models. Follow the Google managed setup in that case, because the Anthropic managed steps cover a different service.